**Q: Passing the same avatar photo twice in QuickDesign locks the face in harder, yes?**

It doesn't. The QuickDesign skill lists this among the common mistakes in multi-reference generation with nano-banana-2 and Seedance 2.0 R2V. References are labeled in submission order, so repeating the avatar makes it both `@Image1` and `@Image2`. According to the skill, the duplicate does not strengthen identity and only confuses the model. One identity reference is enough. In the skill's own image edit example, the avatar appears once as `@Image1`, while `@Image2` and `@Image3` go to a side photo and a top photo of the product.